### One request, two models: how is it metered?

*Finance asked me whether a request that falls back is counted once, at the price of the model we asked for. I honestly don't know.*

Metering is per attempt, not per request. Under server-side fallback, the Messages API beta that retries a refusal on another model, every attempt is billed at the prices of the model that ran it, and every attempt counts against that same model's rate limits.

Say you request Claude Opus 5.5 and it declines, then Claude Opus 5 answers. The first attempt uses Opus 5.5 prices and limits, and the second uses Opus 5 prices and limits. The response lists the attempts in `usage.iterations`, each with its own `model` and token counts; the fallback model's entry has type `fallback_message`.